**A known server key that still fails the check**

Ilse manages locked-down desktops at an architecture firm, where a policy decides which programs may run. A user's connection test in Claude Desktop reports "Host key changed or not trusted". The server's key hasn't changed, and it is already recorded on the device.

That wording is how the connection test reports a host key failure when an SSH remote session uses Claude Desktop's built-in SSH client. The matching error card is "SSH host key verification failed".

The built-in client fails the check even for a known key when it can't run `ssh-keygen`. An application control policy like Ilse's is one way that a device can block the program. If the device blocks `ssh-keygen`, she allows it to run.

When the key really has changed or was never trusted, the user checks and records it by connecting from a terminal, then retries.